An application that saves an agent's answer to a database should store the buffered `agent.message` from Claude Managed Agents (beta), and never the text that it pieced together during generation. The pieced-together text may be cut short: when the server is under load, a client can receive an unbroken opening stretch and then nothing more for that event, while the buffered message still comes through whole. The cause is the best-effort nature of live previews, whose `event_delta` events the server is allowed to shed.